Omar, a systems administrator, wants a quick look from the terminal at the URLs that receive his organization's event deliveries from Anthropic, without writing a program. A single curl command against the Claude API's beta call List Organization Webhook Endpoints does it:

```bash
curl https://api.anthropic.com/v1/organizations/webhooks \
    -H 'anthropic-version: 2026-10-21' \
    -H 'anthropic-beta: webhooks-2026-10-07' \
    -H "Authorization: Bearer $ANTHROPIC_API_KEY"
```

The API key comes from the `ANTHROPIC_API_KEY` environment variable and travels as a bearer token. If Omar wants a shorter command, he may drop `anthropic-version`, which is optional for this endpoint. He has to keep `anthropic-beta`, since a request without it returns `404`. The same status comes back until Anthropic turns organization webhook endpoints on for his organization, and the feature is not offered to organizations with HIPAA readiness enabled.